The Claude API's Update Workspace endpoint (`POST /v1/organizations/workspaces/{workspace_id}`) accepts six body parameters: `data_residency`, `display_color`, `external_key_id`, `name`, `tags` and `user_profile_id`. Every one of them is optional. Together they cover the Workspace's data residency configuration, its color in the Anthropic Console, its customer-managed encryption key, its name, its user-defined tags and an attached user profile.